**Basic RAG baseline scores in the Claude Cookbook RAG guide**

Level 1 of the Claude Cookbook guide to retrieval augmented generation (RAG), published July 2, 2024, is a Basic RAG pipeline over the Claude documentation. On a 100-question evaluation it reached average precision 0.4283, average recall 0.6592, average Mean Reciprocal Rank (MRR) 0.7367, average F1 0.5193 and end-to-end accuracy 0.71. Claude 3 Haiku generated the answers in that recorded run and Claude 3.5 Sonnet judged them, so a re-run on current models will produce different absolute values.